The `period_to_date_spend` value on Spend Limits API rows, such as those from `GET /v1/organizations/spend_limits/effective`, shows what a Claude Enterprise member has spent so far in the period. It can read `"0"` even for someone who is active. This happens when the spend reading is temporarily unavailable: the API returns `"0"` in the field and does not raise an error. Treat the value as informational.